# Reading the logs: four Resumable Messages surprises explained

The entries below come up when monitoring a client that uses Resumable Messages, the Claude Platform beta (header `resumption-2026-10-08`) for continuing a stopped turn with a resumption token.

### HTTP 200 with `stop_reason: "server_timeout"`

This is the normal result of reaching the server timeout, the limit on how long the API works on one request. It can appear sooner than the timeout value suggests. A dashboard that counts only `timeout_error` responses will miss these stops, because that error is reserved for a request with no new output or one that the API can't stop cleanly.

### `resumption_request_changed` with no edit in the application code

Compare the serialized `tools` and `output_config` objects in the two requests. Their JSON keys need the same order, and a library or database in the path may have rearranged them. Next, look at fields such as `thinking.block_binding`. If a change there altered the blocks Claude sees, a token from a `max_tokens` or server timeout stop returns this error.

### A token that was useless after a ten-minute queue delay

Check its kind. Ordinary tokens last 24 hours, but an `available_on_other_model` token expires after 5 minutes. It is also tied to the platform, in addition to the organization and workspace that received it.

### Tokens of very different lengths

The size follows the incomplete block, so a longer unfinished block yields a larger token. Don't pass it through a header with a size cap or save it in a length-limited column. Include it when estimating the body size, since it counts toward the request size limit. On a cloud platform, the platform's own request size limit is the one to measure against.